**Q: I store transcripts with their thinking blocks and replay them later. When is that safe for the Claude API prompt cache?**

It is safe when the receiving model can read the blocks and you send them back unchanged. Under those two conditions, the cache stays intact.

Watch the direction of the replay. Thinking blocks produced by Claude Fable 5.2 or Claude Mythos 5.2 can't be read by any model released earlier. Send such a transcript to an earlier model and the API drops those blocks on that request, so the messages cache changes from the position of the dropped block onward. No cache-preserving form exists for a dropped block. Bear in mind too that caches are model-scoped, so a different model never reads the original model's entries anyway.